Active is the lifecycle state of a Claude model that Anthropic fully supports and recommends for use. Anthropic advises moving workloads onto Active models to maintain the highest level of support and reliability, since deprecated models are likely to be less reliable. In Anthropic's model status table, an Active entry shows "N/A" in the Deprecated column and a tentative retirement date that begins with "Not sooner than". For example, `claude-opus-5-6` is listed as Active, N/A, "Not sooner than December 21, 2027".